**Q: How often should I refresh the GitHub repo in my Claude project? I figured it only mattered on the day I added it.**

It keeps mattering after that day. Refresh the project's GitHub sync periodically so that Claude is working with the most up-to-date version of your codebase. You do this with the "Sync" icon on the repository in the project, which fetches the latest changes for the files and folders that you previously selected.

Two moments deserve particular attention: just before you start a new analysis, and whenever you know that the repo has had significant changes. A sync ahead of a code review question, for instance, means that Claude's answer draws on the current code.